Claude Sonnet 5 session costs under the two prompt cache durations were recorded on August 23, 2026 in Anthropic's 20-issue triage job, with cache reads priced at $0.20 USD per million tokens. Without pauses, the 5-minute cache won at $0.60 USD per session against $0.70 USD for the 1-hour cache. With 5% of turns paused the two were about equal, at $0.69 USD and $0.70 USD. With 10% paused the order flipped: $0.99 USD on the 5-minute cache and $0.71 USD on the 1-hour cache.